The cash-flow-snapshot skill in Anthropic's small-business plugin tells Claude always to say what a forecast was built from, since owners take these forecasts to lenders and named inputs make them defensible. Anything unavailable on that run is listed too, as in the skill's example:

```
Built from: QuickBooks (AR, AP, fixed costs), Shopify (payout timing), Ramp
(uncoded card spend).
Not available this run: Stripe — auth expired. Any Stripe revenue is missing
from these inflows.
```

The skill holds that the second half matters more: an owner who knows what is missing can judge the number, and one who doesn't will trust it completely.